Can you show the token's value, or only rotate it? That question settles the leak response for a research preview MCP tunnel in claude.ai when your organization lacks access to MCP tunnels. Rotation alone points to the **Beta token** steps. A value that can be shown points to the "This is a beta tunnel" steps. You need this test because, without that access, the page has neither a banner nor a **Beta token** to go by and shows a **Tunnel token** instead.